`/design` and `/slides` are the commands a user types in Claude Desktop, running through a third-party provider, to start a design or a slide deck. Opening the Artifacts page is another way to begin one. A command is not always needed, because Claude can also pick either type on its own. These entry points belong to the Design and Slides beta that Anthropic announced on November 19, 2026.